**Why a bare `TEXTJOIN` or `MAXIFS` returns `#NAME?`**

A `#NAME?` error from `TEXTJOIN`, `CONCAT`, `IFS`, `SWITCH`, `MAXIFS` or `MINIFS` in an openpyxl-written workbook has a specific cause, according to Anthropic's xlsx skill. The openpyxl library writes formula text into the XML exactly as given, while Excel keeps post-2007 function names in prefixed form and only hides the prefix on screen. These six functions do work once the name carries that prefix, which is `_xlfn.`: for example `_xlfn.TEXTJOIN`, `_xlfn.SWITCH` and `_xlfn.MINIFS`, and likewise `_xlfn.CONCAT`, `_xlfn.IFS` and `_xlfn.MAXIFS`.